# Request form: Enterprise Admin API key for a Claude Tag audit

**Requester:** Workplace tools team

**What is needed?** An Enterprise Admin API key with the `read:claude_tag` scope. An audit of Claude Tag settings needs no other scope. The script takes the key from `ANTHROPIC_API_KEY`.

**Is the organization eligible?** Yes. The Claude Tag API is in beta under the header `experimental-claude-tag-2026-10-21`, and only Claude Enterprise organizations can use it. We are one.

**Why an audit?** Our three goals match the usual reasons for one:

- Explain Claude's behavior when it puzzles people in a particular Slack channel.
- Find where access to a sensitive system is attached. Such access can sit in a Bundle, a named set of access such as connectors and repositories.
- Report Claude's configuration for all channels.

**What is out of scope?** An audit shows what applies in each channel and where Bundles are attached. Comparing channels with configuration files that we maintain is the job of syncing settings from version control. Naming the person who changed a setting is the job of Claude Tag Activity Feed events.

**What will the audit do, in order?**

1. List the Slack workspaces.
2. List the channels of each workspace.
3. List the channels stored under the ID of our connected Enterprise Grid.
4. List the Bundles and each Bundle's targets (its attachments).
5. Match targets to channels and workspaces.
6. Look in claude.ai for access and channels missing from the lists.
7. Flag settings and access that our policy forbids.

The script reads each paginated list through to its last page.